`downloadable` is a field on each entry that the beta call `client.beta.files.list` returns in the TypeScript SDK. It matters when the list is scoped to a Claude Managed Agents session with `scope_id`, because such a list also holds the files you mounted into the session. Test the field first and skip any entry where it is falsy before calling `download`.

```typescript
const files = await client.beta.files.list({
  scope_id: session.id,
  betas: ["managed-agents-2026-04-01"],
});
for (const f of files.data) {
  if (!f.downloadable) continue;
  const resp = await client.beta.files.download(f.id);
}
```